**Did a release you skipped require new keys?**

Jumping several versions of self-hosted Claude Managed Agents can mean passing over a security fix that asks operators to replace keys, or some other uncommon change. Follow the documented upgrade procedure for the upgrade itself, even where the changelog describes a procedure of its own. To find those fixes and rarer changes, go through each later release's entry in the new archive's `CHANGELOG.md`.